**What each record of Claude Academy progress contains**

An ID that begins with `acen_` marks one member's enrollment in one Claude Academy course. The record carrying that `id` names the member in `actor`, the course in `course_id` and `course_title`, and the progress in `status`. Its timestamps are `created_at`, `updated_at` and `badge_issued_at`, and its `type` is `"academy_enrollment"`. Such a record is an `AcademyEnrollment` object. The Claude API returns these objects in the `data` array of `GET /v1/organizations/academy/enrollments` (List Academy Enrollments), for Claude Enterprise organizations without HIPAA readiness, given an Admin API key scoped `read:academy`.